Workload Identity Federation with Okta lets an Okta service application authenticate to the Claude API, and it has prerequisites in three places. The Okta organization needs API Access Management enabled, since custom authorization servers require it. The person doing the setup needs permission in the Claude Console to create service accounts, federation issuers and federation rules for the Anthropic organization. The workload must be able to request a token from Okta's `/v1/token` endpoint and reach `api.anthropic.com`.